# Troubleshooting: an async-tools loop ends at the wrong time

This entry covers Python loops that use async tools on the Claude Messages API. In such a loop, the application answers a slow tool call with `"status": "running"`, runs the work itself, and sends a final `tool_result` later.

**The loop dies during a short API overload.** Check how the client was created. The Anthropic Python SDK defaults to 2 retries, which a brief overload can exhaust while a call is running. Use `anthropic.Anthropic(max_retries=10)`.

**The program exits after Claude says the tests are running.** The loop is probably treating a response without tool calls as the end. An ended turn is normal and doesn't end the work. Store the response, wait up to an idle limit for a running call to finish, and send its result in a new `user` message. Stop when no result arrives.

**The loop gives up before a slow tool finishes.** The idle limit is too short. A value such as `MAX_IDLE_SECONDS = 1800` works only if it exceeds the time your slowest tool takes.

**A call never produces a final result.** The work has no time limit of its own. Give it one so that every call ends, and make it quit when your application signals a stop, child processes included.

**The history contains a cut-off tool call.** A `stop_reason` of `max_tokens` can truncate a call. For anything other than `tool_use` or `end_turn`, stop and keep the response out of `messages`:

```python
if response.stop_reason not in ("tool_use", "end_turn"):
    print(f"Claude stopped early: {response.stop_reason}")
    return
```

**The history contains an empty assistant message.** Check the content before storing it, and skip responses that have none:

```python
if response.content:
    messages.append({"role": "assistant", "content": response.content})
```